A DevOps engineer at an electronics seller must run the shopping assistant through the company's AWS account and wants to pin a library version that supports it.

For Bedrock's Mantle endpoint, which speaks the Messages API, the deployment guide of the anthropics/commerce-agents repository passes `AsyncAnthropicBedrockMantle`. It uses the standard AWS credential chain, and model ids carry the `anthropic.` prefix:

```python
from pathlib import Path

from anthropic import AsyncAnthropicBedrockMantle
from shopping_agent import ShoppingAgentConfig
from shopping_agent_runtime import ShoppingAgent

agent = ShoppingAgent(
    backend=your_backend,
    skills_dir=Path("shopping-agent/skills"),
    config=ShoppingAgentConfig(
        model="anthropic.your-served-model", memory_model="anthropic.claude-haiku-4-5"
    ),
    client=AsyncAnthropicBedrockMantle(aws_region="us-east-1"),
)
```

Mantle takes dateless ids from its own lineup, so the served model name should be confirmed against the platform's catalog. On versions, the repository's packages declare `anthropic>=0.91`. That release adds `AsyncAnthropicBedrockMantle`, the newest of the client classes the guide uses.